**Where the endpoint URL comes from on Anthropic-managed Google Cloud**

A developer calling Claude through a Google Cloud project, on the offering that Anthropic operates, has no URL to type into SDK code. Building the endpoint is the client's job, and writing it by hand is to be avoided. What the developer supplies instead is configuration: which Google Cloud project, which Anthropic workspace, and which location. Those three values (project ID, workspace ID and location) configure the beta SDK clients for Claude Models on Google Cloud (Anthropic managed), such as TypeScript's `AnthropicGoogleCloud`.

```typescript
import { AnthropicGoogleCloud } from "@anthropic-ai/google-cloud-sdk";

const client = new AnthropicGoogleCloud(); // no endpoint URL here
```